**I'm new to Claude Tag. Where do I put guidance that Claude should always see in our Slack channel, and how long can it be?**

Use the `instructions` setting of the Claude Tag API, which is in beta and limited to Claude Enterprise organizations. It holds standing guidance that Claude reads in every session, and a channel's page in claude.ai shows it as **Channel instructions**. The text can be at most 8,192 characters, counted after leading and trailing white space is trimmed, so a stray newline at the end doesn't use up the limit.

Don't confuse it with a Bundle's instructions, which claude.ai labels simply **Instructions**. Those are separate from the Claude Tag settings.